**Which tool is `str_replace_editor`?**

A `tool_use` block named `str_replace_editor` is what an application sees when the model calls the `text_editor_20241022` version of the text editor tool through the Claude API beta Messages endpoint (POST `/v1/messages`). The calling name does not resemble the version string, so a definition needs both values written exactly: the fixed `name` and the dated `type`.

```json
{
  "name": "str_replace_editor",
  "type": "text_editor_20241022"
}
```